"Not for one question at a time" is a rule for Claude Managed Agents (beta) that stays in force alongside the advice to add reviewers in dynamic workflows. Under the rule, an agent that answers questions or solves problems one by one works out each answer itself, with no extra checker, voter or auditor agents and no second model pass, however much accuracy is stressed. A checker is built only if the user explicitly asks for one. The reviewing agent recommended for workflow runs has a different scope: the many items that a single run processes.